The Step 4 decision rule in an eval-driven cost-reduction search for a Claude app has two outcomes. The re-probe tests a single cheaper cell, meaning one pairing of model tier and effort level, after prompt tuning. If the cell passes and costs less than the incumbent configuration, it becomes the configuration that the final confirm tests. In any other case the incumbent stands. Neither outcome reopens the model × effort search, and no second cell is tried.